At a freight company, a developer is wiring a dispatch agent to a protected shipment-tracking tool. Her draft names the tool each time a run starts and attaches login details to the entry.

Neither choice fits workload authorization grants, the beta feature of self-hosted Claude Managed Agents in which the server obtains an OAuth access token for each agent in place of a token the developer supplies. For grants, the MCP server is declared on the agent, not on the session. That declaration includes the MCP server's toolset and its exact URL, and it has no `auth` field.

She moves the tracking server's entry onto the agent definition, adds the toolset, copies the URL exactly and deletes `auth`. The grant itself is requested through a `wag` credential that she later adds to a vault.